**Design note: where GitHub credentials live in a Java Managed Agents session**

Two GitHub credentials appear when a Claude Managed Agents session, created through the Java SDK's `client.beta()` namespace, mounts a repository. Each is set in its own place.

The first is the GitHub MCP credential. It is stored in a vault, the Managed Agents object that holds credentials, and the session receives the vault by ID through `.addVaultId(vault.id())` on `SessionCreateParams.builder()`.

The second belongs to the repository resource, which is the description of the mounted repository. That resource has a token of its own, set beside the repository's address and its mount location:

```java
BetaManagedAgentsGitHubRepositoryResourceParams.builder()
    .url("https://github.com/org/repo")          // which repository
    .mountPath("/workspace/repo")                // where it is mounted
    .authorizationToken("ghp_your_github_token") // a GitHub token
    .build()
```

Since this token is part of the resource, replacing it is an update to the resource. On an existing session, the call is `client.beta().sessions().resources().update(...)`:

```java
import com.anthropic.models.beta.sessions.resources.ResourceUpdateParams;

client.beta().sessions().resources().update(repoResourceId, ResourceUpdateParams.builder()
    .sessionId(session.id())
    .authorizationToken("ghp_your_new_github_token")
    .build());
```

The update needs two identifiers. `repoResourceId`, the ID of the repository resource, is the first argument. The session's ID travels inside the params object through `.sessionId(...)`. An application that rotates tokens should therefore keep track of the session and the resource as separate values. The packages differ as well: `ResourceUpdateParams` comes from `com.anthropic.models.beta.sessions.resources`, one level below the `sessions` package.